After a 5xx error on page 40 of a Claude event download, an engineer at a freight-rail scheduler faces a choice: resend the request, skip forward, or start over. She worries that the failed call "used up" her position.

It did not. In the Compliance API, a request that fails with a 5xx, a timeout, or a network error does not advance the paging position. A cursor or page token from a successfully returned page remains valid, so she retries the identical request with the same `after_id`. Her code moves to the next cursor only after storing the page that the cursor points past.

Page tokens on the local session endpoints are the exception over longer pauses. Local session message tokens expire 24 hours after the first page of a pass, and older local session list tokens can skip sessions.